**We've inherited a pile of badly labeled Claude API keys, and I'd like to clean them up from a script instead of clicking around. How far will the Admin API take me?**

For keys that already exist in a Claude Console organization, the Admin API gives you three operations and no more:

- Read a key, which is how you audit what you have.
- Rename a key, so your vague labels can become meaningful ones.
- Change a key's status.

That covers the relabeling job you describe. If the cleanup shows that you need replacement keys, the script can't produce them, because API keys are created in the Claude Console rather than through the Admin API.